**From the end of a Zoom meeting to a file in your storage**

Once a Zoom meeting is over and the cloud recording has finished, a webhook event named `recording.completed` reaches your endpoint. That event is the cue to fetch the recording via the API and then upload it to storage you control. Removing the copy held in the Zoom cloud is optional and follows a successful upload. Counted from the end of the meeting, these are five steps, and they make up the Recording Download Pipeline workflow in the partner-built Zoom plugin in anthropics/knowledge-work-plugins.